**Plugin upload failed. Which status codes mean nothing was saved?**

For one request to Create a plugin or Create a version in the Plugins API:

- `400`, `401`, `403`, `413`: not stored. Fix the cause.
- `429`: not stored. Wait for the time in `retry-after`, then resend.
- `503` with `error_code: "registration_pending"`: stored, but the version's skills were not fully registered with claude.ai. Run the registration again by uploading the same files.
- Any other `5xx`, or no response: possibly stored. Check before resending.

`404` and `409` almost never mean stored and need their own checks. These meanings cover a single request. The SDK and the `ant` CLI retry by default, so an earlier attempt within the same call might have stored the upload.